The winner of the Claude Code Global hackathon was a personal injury lawyer with zero coding background, as a session description for Code with Claude on claude.com tells it. After that win, the same description reports, the lawyer brought an AI system for reviewing permits as far as production city pilots. That permit review system is named CrossBeam.